Quote marks around text extracted from an error response can be dropped in the Anthropic CLI (`ant`), provided the installed version is 2.7.0 or later. You pick the string out of the error with a GJSON path passed to `--transform-error`. The unquoting then comes from the same flag that handles strings chosen with `--transform`, namely `-r`, whose long name is `--raw-output`.

```sh
ant models list --format json --transform-error '<GJSON path>' --raw-output
```